**Three venue agreements, one list of conflicts**

A touring theater company signs a separate agreement with each venue, and its developer wants a tool that flags clashing load-in dates and fees. Reading the agreements one after another is slow, and the comparison needs all of them at the end.

This matches a common shape for a workflow in Claude Managed Agents (beta), where a workflow is a program an agent writes to run many agents. The program can fan out, meaning run agents at the same time, and then consolidate. In one example, three agents read contracts simultaneously in a phase named "Read the contracts." The program then passes their results to a single agent in a second phase named "Reconcile the findings."

The developer shouldn't hard-code those names or counts. They are an illustration, and each workflow that the agent writes has its own phases and agents.